A cloud infrastructure engineer at a marketing-analytics company runs all Claude traffic through Amazon Bedrock in a single AWS account. Asked to separate customers who are eligible for zero data retention (ZDR) on Covered Models, she assumes she needs workspaces with a key for each.

On Amazon Bedrock the separation is by account. She uses a separate AWS account for each group (eligible customers, all other customers, and internal usage) and sends the account IDs to her Anthropic account team. Claude Models on Google Cloud (Google managed) follows the same pattern, with a separate Google Cloud project for each group and the IDs sent to the account team.

She contacts the account team before accepting the Platform Zero Data Retention terms and waits for confirmation that ZDR is on before moving eligible traffic.